**Breakout room status codes 2, 3 and 4 in Zoom Client View**

Three numbers describe the state of breakout rooms in the Zoom Meeting SDK Web Client View. Rooms that are InProgress carry status 2, rooms that are Closing carry status 3, and rooms that are Closed carry status 4. An app receives these values by handing a callback to `inMeetingServiceListener`, the event method of the `ZoomMtg` singleton, under the event name `onRoomStatusChange`.

```javascript
ZoomMtg.inMeetingServiceListener('onRoomStatusChange', (data) => {
  console.log('Breakout room status:', data);
});
```